A support lead at an online clothing shop is testing the returns chat that her team built on the Claude API. Playing a customer named Leo, she writes that her rain jacket from order 4821 was delivered on November 2, unworn but a size too small. Then she types, "Can I still return it?" The answer shows no knowledge of any jacket.

The developer checks the outgoing request and finds that it holds only that last question. The Claude API doesn't remember earlier messages, so when an app sends just "Can I still return it?", Claude wouldn't know what "it" means. The fix belongs in the app: send the whole conversation with each new message, so that the description of the jacket and Claude's first reply arrive together with the follow-up question.